**The `/clear` command in Claude Code**

`/clear` wipes the conversation in Claude Code and starts fresh.

```
/clear
```

Only the chat history is removed, while `CLAUDE.md` and project files remain available. Running it whenever you switch tasks is the single most effective lever for both quality and cost. The command cannot be undone. If something in the history might still be needed, copy it out first, or run `/compact` instead, which keeps a summary of the conversation.